Path prefixes (a Bundle credential's `path_prefixes`) and path patterns are text that Claude Tag rule events in the Activity Feed never contain. Comparing one `ccr_agent_proxy_rule_updated` event with the previous event for the same rule therefore won't show a reworded path. The current text comes from reading the domain entry or reading the credential. A read-only credential is the exception, as its paths appear only in claude.ai. The Claude Tag API is in beta and limited to Claude Enterprise organizations.